**Q: What happens to my token count if I switch on every optional member of Claude's browser toolset?**

Turning on all four optional members of `browser_toolset_20260801` adds about 880 input tokens per request. That sits on top of the default cost of declaring the toolset on the Claude API, which is about 6,600 input tokens: roughly 6,670 on Claude Sonnet 5 and roughly 6,610 on the other supported models. With everything enabled, you land near 7,550 or 7,490 respectively.

The default figure covers the member tool definitions together with the tool use system prompt. You can also go the other way, since disabling members with `configs` lowers the count. Browser use follows standard tool use pricing, so this overhead is billed as input tokens for the model you call.